`event.asAgentMcpToolUse()` reads an MCP tool call from a Claude Managed Agents session stream once `event.isAgentMcpToolUse()` has returned true. The Anthropic Java SDK's beta API delivers these calls as an event type separate from agent tool use, and they can pause for confirmation in the same way. The branch checks for `ASK` and answers using `call.id()`. In the snippet, `confirm` is an application helper that sends the allow or deny event, and `approve` is the application's decision function.

```java
var ask = Optional.of(BetaManagedAgentsAgentEvaluatedPermission.ASK);
if (event.isAgentMcpToolUse()) {
    var call = event.asAgentMcpToolUse();
    if (call.evaluatedPermission().equals(ask)) confirm.accept(call.id(), approve(event));
}
```